**Q: Browser login keeps failing for Claude Code on one of my machines, though it works fine on my laptop. Can I skip the browser on the broken one?**

Yes, and the method depends on how you use Claude Code.

With a claude.ai subscription, run this on a machine where sign-in works, such as your laptop:

```bash
claude setup-token
```

It prints a token. Set that token as the `CLAUDE_CODE_OAUTH_TOKEN` environment variable on the machine where the browser sign-in fails.

Without a claude.ai subscription, use an API key instead. Take a key from the Claude Console and set it as the `ANTHROPIC_API_KEY` environment variable on that machine.